A growth manager at a language-learning company has two puzzles. Her interviews produced several themes and she can't tell which matter most. Meanwhile, a dashboard shows retention falling, with no explanation.

Anthropic's product-management plugin addresses both in its synthesize-research skill. For the first puzzle, it advises using quantitative data to prioritize qualitative findings: a theme from interviews is more important if usage data shows that it affects many users. She can check each theme against analytics and rank them by reach.

For the second, it advises the reverse: using qualitative data to explain quantitative anomalies. Its illustrative example is close to her case: "A drop in retention is a number; interviews reveal it is because of a confusing onboarding change." The dashboard tells her that something moved, and talking to users can reveal why.